A freelance developer must quote a monthly price for a wedding-venue finder that checks availability and catering options with Claude on the Claude API. His draft estimate counts the prompt and the tool results as input and leaves out Claude's reasoning.

That estimate is too low for an agent with thinking, where Claude reasons in `thinking` blocks between tool calls. All requests in a tool loop belong to one assistant turn, and earlier thinking remains in the context, billed as input, while the turn continues:

```text
Request 1 returns: [thinking A] [tool_use]
Request 2 input includes thinking A; returns: [thinking B] [tool_use]
Request 3 input includes thinking A and thinking B
```

The rule applies on every model. Some requests add no new thinking, because Claude determines the need again for each request, and the first request after user input typically holds most of the reasoning.